Screen sharing in a Zoom meeting produces one Zoom WebSocket event at the start and another at the end. The Zoom plugin's WebSockets event reference gives each a sample with a `participant` object holding `id` and `user_name`. A `sharing_details` object with `content` and `date_time` appears in the sample for the start, `meeting.sharing_started`, and is absent from the sample for the end, `meeting.sharing_ended`:

```json
{
  "event": "meeting.sharing_ended",
  "payload": {
    "account_id": "abcD3ojkdbjfg",
    "object": {
      "id": 1234567890,
      "uuid": "abcdefgh-1234-5678-abcd-1234567890ab",
      "participant": {
        "id": "participant123",
        "user_name": "John Doe"
      }
    }
  }
}
```